**Q: We already stream Claude Cowork events over OpenTelemetry. If we want one audit trail that also takes in chats and Claude Code, do we have to tear that out?**

Keep it and add the Compliance API, since organizations already using OpenTelemetry (OTel) can run both in parallel. The Compliance API covers Cowork (via Claude, Claude Desktop, and Claude Mobile) and Claude Code (via CLI and Claude Desktop) alongside Claude chats. That gives you one audit trail, with every session attributable to an individual user.

OTel monitoring for Cowork, available on Team and Enterprise plans, continues to provide the real-time event stream for your SIEM and observability tools, and its coverage includes Cowork on web and mobile too.